`PreToolUse` is the Claude Code hook event that fires before a tool call executes. Its stdin JSON includes `hook_event_name`, the event that triggered the hook; `tool_name`, the tool Claude is about to use; and `tool_input`, the arguments Claude passed to that tool. For Bash, the `command` field inside `tool_input` holds the shell command. The input for `npm test` looks like this:

```json
{
  "session_id": "abc123",
  "cwd": "/Users/sarah/myproject",
  "hook_event_name": "PreToolUse",
  "tool_name": "Bash",
  "tool_input": {
    "command": "npm test"
  }
}
```